**Connecting the `~~calendar` connector**

The `~~calendar` connector of the Common Room plugin, a partner-built plugin in the anthropics/knowledge-work-plugins GitHub repository, is the optional link to a user's calendar tool. Connecting it takes two actions from the user: installing a compatible calendar MCP server, and ensuring that the server is authenticated. After that, the plugin automatically detects the calendar and uses it when it is available.